The ip-legal portfolio skill in Anthropic's claude-for-legal repository says it works much better when connected via MCP to an IP management system (IPMS): Anaqua, Clarivate IPfolio, AppColl, Patrix, Alt Legal or FoundationIP. A connected IPMS supplies the full docket, maintenance fee schedules and incoming correspondence. When the register is empty and an IPMS is connected, the skill offers to pull the portfolio and initialise the register. A direct USPTO connection via customer number is described as not currently available as an MCP and is on the wish list in `CONNECTORS.md`. With neither connection, the user can paste a docket or upload a spreadsheet.